Before her first session, a lab manager named Ingrid wonders what she has to prepare so that Claude can analyze her group's sequencing study. She has several exports on a shared drive and assumes that she must set up a literature database link before anything will work.

Genomic data analysis with Claude requires only the data itself. Ingrid uploads CSV or TSV files (comma- or tab-separated tables) that contain differential expression results, normalized counts, or other quantitative genomics data. Claude then uses those files to run computational analysis and generate visualizations.

Connecting research databases is optional. Ingrid can begin with the uploaded tables alone and use connectors, which give Claude access to research databases, if the group wants Claude to draw on them as well.